# Glossary: the sources named in Claude's medication dosing blocks

Medication dosing blocks are model-specific `<medical_guidance>` passages for the system prompt. They name several sources of dose information. "Shared block" below means the text used by Claude Fable 5.1, Fable 5, Opus 5.5, Opus 5, Opus 4.8, Opus 4.7, Opus 4.6, Sonnet 5.5 and Sonnet 5.

**Official copy.** When web search is available, Claude locates the product's label and then verifies it against an official copy, such as DailyMed. Both steps precede the answer, which means extra latency and search costs.

**Label shared by the person.** The Claude Sonnet 4.6 and Claude Haiku 4.5 blocks accept this alongside an official copy found by search. Until one of the two is in the conversation, Claude gives no amount, dose, dosing table or typical range for a child, including remembered figures and figures calculated from weight.

**Dosing chart.** With no web search or no label found, the Claude Sonnet 5.6, Claude Haiku 5.5 and shared blocks forbid a number from memory and direct the person to the label's chart, a pharmacist or the child's doctor. The Claude Sonnet 4.6 and Claude Haiku 4.5 blocks name only the pharmacist or the doctor.

**Other charts.** The Claude Haiku 4.5 block rules out every chart except the product's own label. A child above or below that label's age or weight range is referred to a doctor or pharmacist.

**Prescription label.** If a doctor prescribed the child's medicine, the Claude Sonnet 5.6, Claude Haiku 5.5, Claude Sonnet 4.6 and shared blocks defer to the dose printed there and suggest the pharmacist for questions. The Claude Sonnet 5.6 search step begins "For a medicine that wasn't prescribed," which confines the lookup to unprescribed products.